**My Managed Agents session had a budget, a big workflow run was going, and we ended up a bit over. Shouldn't the budget be a hard stop?**

Some overshoot is expected. When a Claude Managed Agents session hits its budget, all of its open workflow runs pause, but any model request a thread has already begun is allowed to finish. A run can therefore exceed the budget by one request per working thread.

A workflow run (dynamic workflows, beta) executes a program the agent wrote to run many agents in session threads, often at the same time, so several requests may be in flight. At the budget, the session reports `idle` with `budget_reached`. If a tool call is waiting as well, you see `requires_action` instead.